While setting up a Model Context Protocol (MCP) Working Group, Ingrid began inventing her own voting rules, member ranks and escalation ladder, figuring each group wrote these from scratch.

SEP-2149, a Final process proposal created 2025-01-15, divides the work differently. Fixed governance rules stay consistent across all MCP groups and cover decision-making, membership tiers and escalation. They apply automatically and need not be repeated. The per-group charter is where each group defines what is its own: scope, leadership roster and deliverables.

The split exists so that groups do not accidentally diverge on process while keeping flexibility where it matters. Ingrid deletes her homemade rules and spends her effort on scope, leaders and deliverables. SEP-2149 is preserved as a historical record, so she consults the current MCP specification and its changelog for authoritative requirements.